An in-house lawyer who has no written style guide or templates can still come out of setup with one: Anthropic's litigation-legal plugin (claude-for-legal repository) has Claude offer to turn the captured rules into a standalone style memo when nothing was uploaded. Before any structured questions, Claude first checks whether the lawyer can supply a house-style guide, a template board memo, a hold-notice template or exemplar demand letters, and it goes question by question only when the answer is no. This sequence is "Pillar 3 — House style" in the in-house path of the `/cold-start-interview` skill.